# Decision guide: which authentication route for Claude Code Action?

Claude Code Action, used in GitHub workflows as `anthropics/claude-code-action@v1`, supports four ways of authenticating with Claude: the direct Anthropic API, Amazon Bedrock, Google Vertex AI and Microsoft Foundry. The last three use OIDC, short for OpenID Connect. The questions below show what each choice involves.

**Are you calling Anthropic directly?** This is the default method. The documented step passes `anthropic_api_key: ${{ secrets.ANTHROPIC_API_KEY }}`.

**Are you going through Amazon Bedrock?** Put `use_bedrock: "true"` on the action step, and review model access. The Claude Code Action documentation notes that AWS Bedrock automatically uses cross-region inference profiles for certain models. If your model is one of them, access to the Claude models has to be requested and granted in all of the regions that the profile uses.

**Are you going through Google Vertex AI?** The input to set is `use_vertex: "true"`.

**Are you going through Microsoft Foundry?** Set `use_foundry: "true"`. The example workflow also defines an environment variable on the action step, shown here with its placeholder address:

```yaml
env:
  ANTHROPIC_FOUNDRY_BASE_URL: https://my-resource.services.ai.azure.com
```

**Did you pick any of the three clouds?** Two points then apply whichever provider it is. OIDC is the only authentication these providers use in Claude Code Action, and the workflow must include the permission that OIDC needs:

```yaml
permissions:
  id-token: write # Required for OIDC
```